**Glossary: terms for Claude API limits**

Six terms come up whenever developers discuss how much traffic and cost the Claude API allows an organization.

**Usage tier.** The unit in which Claude API limits are organized. Assignment is automatic: an organization finds itself on a tier without choosing one, and it can rise to a higher tier as time passes. Each tier comes with both spend limits and rate limits.

**Spend limit.** The most that an organization's API usage may cost in a month. It is measured in money, and its period is monthly.

**Rate limit.** A per-minute maximum on API traffic. A tier's rate limits are expressed in two units, RPM and TPM.

**RPM.** Requests per minute, the rate limit unit that counts API requests.

**TPM.** Tokens per minute, the rate limit unit that counts tokens. To learn how many tokens a message contains before sending it, call the Token Counting API at `POST /v1/messages/count_tokens`.

**Token bucket.** The name of the algorithm with which the Claude API performs rate limiting.

A quick way to keep the two kinds of limit apart is to look at the unit and the time span:

| Limit | What it caps | Time span |
| --- | --- | --- |
| Spend limit | Cost of API usage | Month |
| Rate limit (RPM) | Number of requests | Minute |
| Rate limit (TPM) | Number of tokens | Minute |